**Keeping the user in charge of which Sentry project gets triaged**

Two decisions stay with the user during guided setup of Anthropic's Sentry triage quickstart: which project to target, and whether the cron deployment stays active. Its skill.md directs Claude to show accessible organizations and projects through the Sentry plugin's MCP tools, to have the user pick rather than guess a production project, and to ask before leaving the schedule on. If the plugin's `sentry` server isn't signed in, the user runs `/mcp`. Before any of this, Claude Code, `jq`, `uv` and `ant` 2.0+ must be installed, with either `ANTHROPIC_API_KEY` alone in `.env` or one `ant auth login`, which serves both the CLI and the SDK.